At the end of each month, Priya, who runs the platform team at a logistics company, is asked what their Claude API use came to and which project was responsible for it. She has been assembling the answer by hand in a spreadsheet.

The Claude Usage & Cost Admin API fits this job, because it gives programmatic access to an organization's Claude API usage and cost data. A script can fetch the numbers she now collects manually. Its common uses match her list closely: monitoring consumption patterns to optimize costs, attributing expenses to teams or projects by workspace, measuring and improving cache efficiency, and producing financial reports such as executive summaries, budget reports and chargebacks.

To start, Priya gets an Admin API key (format `sk-ant-admin...`) from the Claude Console and sends requests under `https://api.anthropic.com/v1/organizations`.